**Chat history for the Claude Office add-ins is kept in my browser, so my spreadsheet contents never leave my computer, right?**

No. The Claude for Microsoft 365 add-ins do store chat history locally in your browser, but they also send your conversations to Anthropic. What gets sent includes the content Claude reads from your open workbooks, documents, presentations, email, and calendar, along with any files you attach. This applies to Claude for Excel, PowerPoint, Word, and Outlook. Inputs and outputs are deleted from Anthropic's backend within 30 days of receipt or generation, apart from the cases described in Anthropic's privacy article "How long do you store my organization's data?".